The Vibe AI plugin's listing in the Claude marketplace includes one sample question to show how the plugin is used. A user asks Claude "what did we decide in Thursday's client call", and the listing says that the answer comes from the user's Vibe AI record, the meetings and calls captured with Vibe Bot, Vibe Dot or the Vibe AI app.